Before an application can offer Claude the tools of a Model Context Protocol (MCP) server, it has to learn what those tools are. The application's MCP client effectively asks the server "what tools do you provide?" and gets back a list of what is available. The question is sent as a ListToolsRequest message, and the server's list arrives in a ListToolsResult.